A change in camera capabilities is reported by the Zoom Video SDK for Web through a payload of two fields. One is `ptz`, holding a `PTZCameraCapability` value, and the other is a numeric `userId`. Requests and responses for camera control have their own events, so the listener for capability changes, as the Zoom plugin for Claude documents it, goes on `far-end-camera-capability-change`.

```javascript
client.on('far-end-camera-capability-change', (payload) => { /* handle */ });
```